Suppose a Python script asks `claude-opus-5-6` for a long analysis with `max_tokens=128000` and only needs the finished text. For large `max_tokens` values, the Anthropic Python SDK requires streaming to avoid HTTP timeouts, so the script opens a stream but skips event handling. The call that returns the whole `Message` from that stream is `get_final_message()`, and the text blocks are then printed from `message.content`.

```python
client = anthropic.Anthropic()

with client.messages.stream(
    max_tokens=128000,
    messages=[{"role": "user", "content": "Write a detailed analysis..."}],
    model="claude-opus-5-6",
) as stream:
    message = stream.get_final_message()

for block in message.content:
    if block.type == "text":
        print(block.text)
```